**Switching from Google managed to Anthropic managed Claude on Google Cloud. Which model IDs need rewriting?**

Only those for models before the Claude 4.6 generation. Claude Models on Google Cloud (Google managed) separates the snapshot date with `@`:

```text
claude-{name}-{major}-{minor}@{YYYYMMDD}
```

Claude Models on Google Cloud (Anthropic managed) matches the Claude API, where a hyphen comes before the date. For Claude Haiku 4.5, `claude-haiku-4-5@20251001` becomes `claude-haiku-4-5-20251001`.

IDs from the 4.6 generation and later are formatted alike in the two offerings. Both use the Claude API's dateless format, `claude-{name}-{major}[-{minor}]`, as in `claude-opus-4-7` or `claude-sonnet-5`, so those entries can stay as written.